**`user.interrupt` followed by `user.message`: stop, then steer**

`user.interrupt` stops a Claude Managed Agents (beta) agent that is in the middle of its work, and a `user.message` placed after it supplies the new direction. The message opens the agent's next turn once the interrupted turn has ended. Both events fit in a single Python SDK call, with the interrupt listed first:

```python
client.beta.sessions.events.send(
    session.id,
    events=[
        {"type": "user.interrupt"},
        {
            "type": "user.message",
            "content": [
                {"type": "text", "text": "Instead, focus on fixing the bug in line 42."},
            ],
        },
    ],
)
```